**Q: All outbound traffic at my company goes through a corporate egress proxy. Can I just set `HTTPS_PROXY` on the machine that runs the self-hosted Agent Proxy?**

That won't cover two kinds of traffic. The session requests that the self-hosted Agent Proxy forwards and its OAuth 2.0 token requests both ignore `HTTPS_PROXY`. The Agent Proxy's machine therefore needs a direct route to the hosts those requests go to, and the Anthropic API is one of them. The self-hosted Agent Proxy is the public beta component that you run between Claude Code sessions in a self-hosted environment and the services they call. Arrange the direct routes with your network team before you move sessions behind it.